Pre-registered adoption gates are the acceptance test of an eval-driven search that aims to make a Claude-powered app cheaper at equal-or-better quality. There are three, all fixed before round 1. The quality band requires the held-out score to stay within a named range of the incumbent, which is the configuration currently in place. The cost margin requires the candidate to be strictly cheaper by more than a registered amount. The mechanism gate requires the predicted cause of the saving to show in the measurements. A candidate that fails any single gate is not adopted.